**The `system` field over a session's lifetime**

The `system` field configured on an agent (`System` in C# and Go, `system_` in Ruby) stays fixed from the start of a Claude Managed Agents (beta) session to its end. A session update cannot edit it. What can be done mid-session is to append system-level guidance by sending a `system.message` event, and that works only on models that support the event.